**From one lookup to a finished answer**

A museum's collections helper must fetch an artwork's record, then its lender's record, reasoning between steps. This Python SDK loop on the Claude API does that with adaptive thinking. `SYSTEM` is the system prompt, `get_record` the tool definition, `RECORDS` the data, and `messages` holds the question.

```python
client = anthropic.Anthropic()

while True:
    response = client.messages.create(
        model="claude-opus-5-6",
        max_tokens=16000,
        thinking={"type": "adaptive", "display": "summarized"},
        system=SYSTEM,
        tools=[get_record],
        messages=messages,
    )
    messages.append({"role": "assistant", "content": response.content})
    if response.stop_reason != "tool_use":
        break
    results = [
        {
            "type": "tool_result",
            "tool_use_id": block.id,
            "content": RECORDS.get(str(block.input["id"]), "Not found"),
        }
        for block in response.content
        if block.type == "tool_use"
    ]
    messages.append({"role": "user", "content": results})
```

The response is appended whole before any result, so its thinking blocks return unchanged; editing or rebuilding them causes a 400 error. Each `tool_use` block gets one `tool_result`, all inside a single user message. The loop ends on any stop reason other than `tool_use`.